**Document is at a URL, another is plain text**

*Beginner here. I have one report hosted as a PDF link and some notes that are ordinary text. Can Claude take both as documents through the C# SDK, or do I need separate block types?*

One block type covers both. In the Claude C# SDK, document input uses `DocumentBlockParam`, and what varies is its `Source`. That property is a `DocumentBlockParamSource`, a union with five members:

- `Base64PdfSource`
- `UrlPdfSource`
- `PlainTextSource`
- `ContentBlockSource`
- `FileDocumentSource`

The hosted report fits `UrlPdfSource`, and the notes fit `PlainTextSource`. Each `DocumentBlockParam` goes into the user message's `List<ContentBlockParam>`, where a `TextBlockParam` can sit beside it with your instruction.